**Q: I'm new to memory stores in Anthropic's beta API. How does the API describe who did something, and can it tell a person apart from an automated caller?**

It uses a type called `BetaManagedAgentsActor`, which identifies who performed an operation. The type is a union, so any given actor takes one of four forms:

```
BetaManagedAgentsActor = BetaManagedAgentsSessionActor or BetaManagedAgentsAPIActor or BetaManagedAgentsUserActor or BetaManagedAgentsServiceAccountActor
```

The names show the distinction you're asking about. `BetaManagedAgentsUserActor` is the form for a user, while `BetaManagedAgentsServiceAccountActor` is the one for a service account. The remaining two, `BetaManagedAgentsSessionActor` and `BetaManagedAgentsAPIActor`, complete the set, as an actor's ID can also refer to a session or an API key.